**We just linked an acquired company's Claude organization under our parent. Does our existing parent-bound audit key now reach their members' personal plugins?**

Yes, if that organization has access to the Plugins API, which is limited to Claude Enterprise organizations without HIPAA readiness enabled. A `read:org_audit` or `read:compliance_org_data` key bound to the parent organization can download files of plugins in members' personal marketplaces in any such organization under the parent. The request names the target in a query parameter:

```
GET /v1/organizations/plugins/{plugin_id}/versions/{version}/content?organization_id=<organization UUID>
```

The `read:compliance_org_data` scope grants this only while the Compliance API is on. Files hidden from claude.ai's admin settings are included. The Compliance API Activity Feed may hold a record of the download, but one is not guaranteed.